**Finding out which model a subagent used**

A Claude Code user who needs to check what model and effort level a particular subagent ran with has had two places to look since the 2.1.243 release (August 25, 2026). One is the agent detail dialogs. The other is the output of the following command:

```
/tasks
```